A server tool on Claude Platform, for instance `web_fetch` or `web_search`, is executed by Anthropic, so its results reach the developer directly and no execution code is needed. One case breaks this rule. If Claude calls the server tool within the same group of parallel tool calls as one of the developer's client tools (tools that run in the application), the developer cannot count on simply receiving the results with nothing to handle.